Requesting messages too early is one way to get `Remote session not found.` from the Claude Compliance API. A remote (cloud) session has nothing to return until it starts, so `GET /v1/compliance/apps/sessions/remote/{session_id}/messages` answers 404 in the meantime. A nonexistent or deleted `cse_...` session gives the identical error, so confirm which case you have through `GET /v1/compliance/apps/sessions/remote`. The early case shows a `status` of `pending`, and the call is worth repeating after that status changes.